"Our drivers have never heard of Claude, so they can't be Anthropic's concern," says the product owner of a car-maintenance app. Its "Ask the Garage" button explains dashboard warning lights, and nothing on screen names the model behind it.

Branding doesn't change how the traffic is attributed. The app calls the Claude API, and Anthropic ties each request to the company's organization. Drivers who press the button are end customers: customers who use Claude through the company's product. Their requests arrive under the company's organization even though they never see the name Claude, so one driver's usage can lead to a restriction or ban on the whole organization.

User profiles fit this case. The app creates one for each driver and sends its ID with every request for that driver, so that a restriction or ban can apply to one profile.